**Q: My team uses Cursor for most of our work. I found a Buildkite plugin on the Claude marketplace, but I assume it's only meant for Claude Code. Is that right?**

No, that assumption is mistaken. The Buildkite plugin is listed in the Claude plugin marketplace at claude.com/marketplace/plugins/buildkite, but its description names more than one coding agent. The listing reads "Official Buildkite skills for Claude Code, Cursor, and other AI coding agents", so Cursor is named explicitly alongside Claude Code, and the skills are described as being for other AI coding agents as well. The listing also calls these the official Buildkite skills, and it includes a "View source" link to the plugin's source.